"Live coding session with Boris Cherny and Jarred Sumner" was a session at Code w/ Claude 2026. It paired Boris Cherny, Head of Claude Code, with Jarred Sumner, the creator of Bun. The two livestreamed their everyday workflows together, and the session was presented as an answer to the question of how the Claude Code team uses Claude Code themselves. A recording of the session is available to watch.